**`server-side-fallback-2026-07-01` belongs on every turn**

`server-side-fallback-2026-07-01` is the beta for server-side fallback on the Claude API, which retries refused requests on another model. It does two jobs. It lets a request set `fallbacks`, and it lets a request carry `fallback` blocks in its message history. The second job is the reason a multi-turn conversation needs the beta on each request instead of only the opening one: a later request that replays such a block without it fails with a 400 `invalid_request_error`.